A freelance web developer keeps plugin folders beside his Claude Code catalog and wrote `"source": "plugins/seo-audit"`. The check rejects it.

In `marketplace.json`, a relative plugin `source` resolves from the marketplace root, the directory that contains `.claude-plugin/`. It must start with `./`, unless it is `"."` or a bare name under `metadata.pluginRoot`.

```json
{ "name": "seo-audit", "source": "./plugins/seo-audit" }
```

Without the prefix, `claude plugin validate` gives the Error `Invalid string: must start with "./"`. Before Claude Code v2.1.285, that mistake printed `Invalid input`. The Error `plugins.i.source: Invalid input` means that `source` matches no source type.

Pointing at a folder outside the root doesn't work either: a relative `source` that escapes the marketplace root gives the Error `Path contains "..": <path>`. A local source that is or traverses a symlink gets a Warning that the path was not read.